# Architecture decision record: a policy for a third-party MCP server

**Context.** Our agent on Anthropic-hosted Claude Managed Agents (beta) will call an MCP server that another company operates and extends with new tools. We must choose its permission policy, which controls whether each tool call runs. The policy placed in `default_config.permission_policy` on the `mcp_toolset` entry extends to tools the server publishes in the future, not just the ones we have seen. The product owner wants a person to approve every call to this server.

**Options considered.**

1. `always_allow`. Calls run with no check of any kind. This option suits only an MCP server that we trust, and we haven't reached that point with this one. Unseen future tools would also run unchecked.
2. `auto`. For each call the server side of Managed Agents settles on one of three results: allow, deny, or ask us. Its checks aren't billed on the Anthropic-hosted service, and it is the recommended policy for most tools. It can, however, run a call that no person approved.
3. `always_ask`. Every call halts until we approve it, the opposite of option 1.

**Decision.** We chose `always_ask` for this MCP toolset, because only that policy meets the requirement of human approval on each call. Our other tools, which carry no such requirement, use `auto`.

**Consequences.** Someone has to be available to answer approval requests for this server. Tools that the server adds later will wait for approval too, with no configuration change on our side.